The editor of a school math newsletter has a verified proof but needs a version tidy enough to print. The math-olympiad Claude Code plugin (anthropics/claude-plugins-official) handles this with a presentation pass, which produces clean LaTeX/PDF after verification passes.

`model_tier_defaults.md` sets how many drafts are written and how a comparator, the step that chooses among them, decides. Haiku writes 3 drafts and the comparator picks the cleanest; the file notes that Haiku's raw output is rougher, so the pass matters more there, not less. Sonnet writes 2 drafts and the comparator picks the cleaner. Opus writes 3 drafts under different instructions, "most elegant," "most elementary" and "shortest," and the comparator picks the best. The file's reason for varying the instructions is that strong models can produce genuinely different styles of proof.